**Allow for this session and bypass permissions mode in Code sessions**

**Allow for this session** and bypass permissions mode each make a Code session on the device stop asking before built-in browser actions on a private-network site. This holds in Claude Desktop on third-party (3P) 19.28495.1 or later. In both cases the site's address must be a private IPv4 address, a single-label name such as `wiki`, or a name with a local-network ending such as `.local`, `.internal`, `.lan`, or `.intranet`. Where `mcpPersistentAlwaysAllowEnabled` is `false`, neither case counts and the questions continue.